**The `session` block in Claude apps gateway**

The `session` block of Claude apps gateway's `gateway.yaml` holds `jwt_secret`, the JWT signing key, and `ttl_hours`, the session lifetime in hours. Anthropic's AWS example, which is a working example rather than a supported production deployment, uses eight hours:

```yaml
session:
  jwt_secret: ${GATEWAY_JWT_SECRET}
  ttl_hours: 8
```

Reducing `ttl_hours` toward 1 gives tighter revocation. On EKS, the example reads the key from a file with `${file:/secrets/jwt-secret}` in place of the environment variable.